**Checking a `relevance` block before publishing**

After adding `relevance` objects to plugin entries in `marketplace.json` so that Claude Code can suggest those plugins, an operator can catch mistakes before users load the marketplace. The check names the field path beside each error or warning, then finishes with `Validation failed`, `Validation passed with warnings`, or `Validation passed`. It runs in the shell and takes the marketplace directory as its argument, as in `claude plugin validate ./my-marketplace`.